**Q: I'm building agents and saw "The prompting playbook" on the Code w/ Claude 2026 program. Is it just about writing better one-off prompts, or does it get into agents?**

It gets into agents. "The prompting playbook" is a session at Code w/ Claude 2026, and its stated subject is how to apply core prompting principles to agentic systems. The session description characterizes those systems by three things they do: they plan, they act, and they adapt. Its focus is therefore on carrying the fundamentals of prompting over to systems of that kind. The one-line description on claude.com reads: "How to apply core prompting principles to agentic systems that plan, act, and adapt."